Kwame runs developer tooling at a manufacturer on Claude Enterprise. His listing of plugin collections shows company ones and employees' personal ones together, and he has been guessing which is which from their names.

The `owner` field removes the guessing. List Plugin Marketplaces in the Claude API (`GET /v1/organizations/plugin_marketplaces`) returns both kinds of plugin marketplace, and `owner` names either the organization or the member whose personal marketplace it is. An organization-owned marketplace shows an object whose `type` is `organization`:

```json
"owner": {
  "type": "organization"
}
```

Kwame's script should check `owner.type`, since `owner` is an object and not a string. To fetch only one kind, he can set the `owner_type` query parameter to `organization` or `user`. Access to the Plugins API requires a Claude Enterprise organization; Claude Platform (Claude Console) organizations and those with HIPAA readiness enabled cannot call it.